The `phase-3-verify` project in Anthropic's How We Claude Code workshop provides two checking commands. `bun run verify` runs the verification matrix headlessly, and `bun run typecheck` runs the type check. Both are issued from inside the project folder after `bun install`.

```sh
bun run verify       # run the verification matrix headlessly
bun run typecheck
```